Company habit at a real-estate listings site is to create every Google Cloud resource in the region nearest headquarters. A developer wonders whether the bucket that Anthropic will write to can follow that habit, and whether doing so costs anything.

For customer-owned storage in Enterprise Frontier Safeguards (beta), which keeps a workspace's Sealed Safety Data in your own bucket, the permitted regions appear in the Claude Console. Open the **Connect storage** dialog and read its **Google Cloud region** list. Any region on it is usable, as a single region and not a dual-region or multi-region.

Anthropic's recommendation is `us-east5`, because its reads and writes to the bucket come from `us-east5`. Choosing a different listed region is allowed but can affect your network transfer costs. When registering through Claude Platform's Admin API, the choice goes in `provider_config`, as `"region": "us-east5"`.